To cut off the signed identity tokens that a self-hosted Claude Managed Agents server sends to an MCP server for an agent, either archive the agent or take the MCP server entry out of it. Neither step invalidates a token that the MCP server already received. Expect such a token to remain usable for up to 5 minutes under the default, until the time in its `exp` claim.